# Worked example: tracing who can still open a Claude artifact

Dana, on a Claude Enterprise plan, builds a launch deck as an artifact and shares it with the Marketing group. She also shares it directly with Omar, who is in Marketing. Here is how access changes over the following months.

**Priya moves from Marketing to Sales.** The identity provider removes her from the group. Group sharing follows current membership, so she loses the deck shortly after the change syncs.

**Omar makes the same move.** His access through Marketing ends, but he keeps the deck because Dana's direct share still reaches him. Membership in another group with access would have had the same effect.

**Lee leaves the company.** Removing someone from the organization, whether or not it is done through the identity provider, removes their access to artifacts at the same time.

**An agency contact needs to see the deck.** Two routes exist, each governed by its own setting. External sharing lets Dana publish the artifact so that anyone outside the organization can open it with a link. Email invitations let her invite named outside people to this specific artifact. Had Dana worked at an Education or K-12 organization, email invitations wouldn't be available.

**The launch ends and the deck sits idle.** A custom retention period set on an Enterprise plan can cover artifacts, so the deck can be permanently deleted if nobody opens it for that period. The same can happen to projects and design systems moved from standalone Claude Design, whose period starts on the day of the move and restarts when someone opens or edits them.